**Boilerplate for a parent span around a Claude call in PHP?**

*Terse version: I need a copy-paste skeleton, including cleanup if the Anthropic PHP SDK call throws.*

Get a tracer from the global provider, start a span, activate it, then put the SDK call in `try` and the cleanup in `finally`:

```php
use OpenTelemetry\API\Globals;

$tracer = Globals::tracerProvider()->getTracer('my-service');
$span = $tracer->spanBuilder('summarize_issues')->startSpan();
$scope = $span->activate();

try {
    $message = $client->messages->create(
        maxTokens: 1024,
        messages: [['role' => 'user', 'content' => 'Hello, Claude']],
        model: 'claude-opus-5-6',
    );
} finally {
    $scope->detach();
    $span->end();
}
```

`my-service` and `summarize_issues` are example names for the OpenTelemetry tracer and the span. With the span active during the call, it contains the SDK span, which contains the Claude API span. The `finally` block detaches the scope and ends the span whether the call returns or throws.